A security reviewer named Tomas is going through a cluster that hosts Claude Managed Agents (CMA) sessions. His question is about agent code that misbehaves inside a sandbox pod: which credential could it find there and turn against the component that hands out work?

With `cma-dispatcher`, the program that polls a CMA environment's work queue and assigns each session a sandbox pod, the answer has two parts. The environment key, which is used to poll the queue, is held only by the dispatcher and never by a sandbox pod. The pod's `worker` container holds nothing that the dispatcher accepts.

What the pod does receive is the work item's secret payload, which embeds the session-scoped token. Tomas can therefore treat the dispatcher as the one place where `ANTHROPIC_ENVIRONMENT_KEY` lives.